A front-end developer, Ingrid, is iterating on a settings-screen mockup from her local project, and the repeated confirmations are slowing her down. She uses Design in a Code session in Claude Desktop on third-party (3P), in **Manual** mode.

In version 20.3155.0 or later, Claude asks before it creates a design or a deck in a Code session and before it saves files to one. Once it has saved a design or deck in the session, it can make small changes to it without asking. Scheduled runs in Code have the same approvals.

To cut the prompts, Ingrid can choose **Always allow** on the create and save approvals. For saves, **Always allow** then also covers files from the session's folders. Claude still asks before some changes, such as uploading an image or a font.